# Interpreting the 2026-11-25 observations of Claude Fable 5.2

Two sets of observations on the Claude API on 2026-11-25 showed how Claude Fable 5.2 treats replayed `thinking` blocks. They concern different checks: the *prefix check* asks whether the conversation before a block is unchanged, and the *model check* asks whether the receiving model reads the producer's blocks.

**Edited history (prefix check).**

| `prefix_mismatch_behavior` | Result |
|---|---|
| `"error"` | 400 |
| unset, beta header sent | 400 |
| unset, no beta header | 400 |
| `"drop_block"` | `prefix_binding_mismatch` drop |

**Switched model (model check).** The partners were Claude Opus 5, Claude Haiku 5.5, Claude Sonnet 5.5, Claude Opus 5.5 and Claude Fable 5.1. Each of them dropped Claude Fable 5.2's blocks as `model_binding_mismatch` and returned 200. In the opposite direction Claude Fable 5.2 read all five, and the response's `input_transformations` list was `[]`.

**The wider rule for moving in.** Claude Fable 5.2 and Claude Mythos 5.2 read each other's thinking. They also read Claude Fable 5.1, Claude Mythos 5.1, Claude Fable 5, Claude Mythos 5, Claude Opus 5.5, Claude Sonnet 5.5, Claude Haiku 5.5, Claude Opus 5 and earlier Opus, Sonnet and Haiku models. This holds on every platform that offers both models of the pair.

**The wider rule for moving out.** No model released before the 5.2 pair reads their blocks. Sending such a conversation to Claude Opus 5.5, Claude Fable 5.1 or a refusal-fallback model costs that request the 5.2 reasoning. The status is 200 under `"error"` as well as under `"drop_block"`, so `"error"` gives no warning of the loss. Claude Opus 5.6 is a destination that does read Claude Fable 5.2 and Claude Mythos 5.2 blocks.